A release engineer named Grace plans to retire the route that her team's MCP (Model Context Protocol) servers use, then set up a clean one next quarter. Dozens of config files contain the current Anthropic-assigned hostname, and she hopes to get the same one back so nothing needs editing.

The Claude API's Tunnels API does not work that way. A tunnel's `domain`, the hostname that Anthropic assigns, is globally unique and is never reused, even after the tunnel is archived. A later `POST /v1/tunnels` call allocates a fresh hostname, so Grace's replacement tunnel will have a different `domain`, and no other tunnel will receive the old one.

She should keep the `domain` value in one configuration variable and build her MCP server URLs from it. The Tunnels API is in research preview, requires the `anthropic-beta: mcp-tunnels-2026-06-22` header, and may change without a deprecation period.